**Q: In the Claude Admin API's Python SDK I add workspace members by passing the workspace ID first. Updating and removing them follow the same argument order, right?**

No, the order flips. On `client.organization.workspaces.members`, `add` and `list` take the workspace ID positionally. For `update` and `remove`, the positional argument is the user ID, and the workspace goes in the `workspace_id` keyword:

```python
import anthropic

client = anthropic.Anthropic()

client.organization.workspaces.members.update(
    "user_01WxYzAbCdEfGhJkMnPqRsTu",
    workspace_id="wrkspc_01JwQvzr7rXLA5AGx3HKfFUJ",
    workspace_role="workspace_admin",
)

client.organization.workspaces.members.remove(
    "user_01WxYzAbCdEfGhJkMnPqRsTu", workspace_id="wrkspc_01JwQvzr7rXLA5AGx3HKfFUJ"
)
```

Here the member becomes a `workspace_admin` and is then removed from that workspace. Claude Console organizations run these calls with an access token in `ANTHROPIC_AUTH_TOKEN` and `ANTHROPIC_API_KEY` unset.